**Q: Just saved the PagerDuty connector in Claude Tag. Quickest way to confirm it's working?**

Ask Claude what it can reach. Go to a channel where the PagerDuty connector is on, start a new thread, and send this message:

```text
@Claude what can you access from this channel?
```

Claude replies with a list, and PagerDuty shows up in it once the connector is live. Two conditions matter for the test. The channel has to be one where the connector is turned on, and the thread should be a fresh one, because new threads pick up the connector automatically while existing threads need you to name the service.